**`"is_error": true` for shell failures**

`"is_error": true` labels a `tool_result` block as the outcome of a failed call to Claude's bash tool, the Claude API client tool whose commands the application runs. Ordinary shell failures qualify. For a command that does not exist, the content is a message such as `bash: nonexistentcommand: command not found`. For a permission problem, the block looks like this:

```json
{
  "type": "tool_result",
  "tool_use_id": "toolu_01A09q90qw90lq917835lq9",
  "content": "bash: /root/sensitive-file: Permission denied",
  "is_error": true
}
```